A sales enablement manager doubts that a tool one employee builds in spare time could ever be shown to a client. A case at Advantage Solutions, a North American retail solutions provider whose frontline work includes retail merchandising routes, went that far.

Anthropic's case study reports that during the company's Claude pilot, one member of the retail merchandising team built a dynamic store-routing model in Claude Code as a weekend project. The model was then used in live client pitches. It was also being piloted with current clients to engage them and sharpen their retail execution strategy. At the time of the case study it was still a prototype, and Advantage was turning it into a deployable solution. Claude Code was the subject of the 301 module, the third level of the pilot's curriculum.